Two services in a subtitle-generation product call Claude on behalf of the same film distributor. One puts the distributor's token in an environment variable. The other hands it to the Anthropic SDK client at construction. `ANTHROPIC_API_KEY` is set on both machines, and the team wonders whether the difference matters.

It does. The token is a Linked billing OAuth access token (Claude Platform OAuth is in beta) that can bill only the distributor. An SDK client that picks it up from `ANTHROPIC_AUTH_TOKEN` sends the API key in its place, so the request isn't limited to the distributor. An SDK client that receives the token when it is built sends the token and nothing else. The first service should therefore pass the token as the client's authentication token at build time, and `ANTHROPIC_API_KEY` should be unset on both machines.